**Test plan: negative cases for an app that uses the Claude Managed Agents advisor**

Scope: an application on Claude Managed Agents (beta) whose agent has an advisor, the model that the primary thread consults mid-turn in a platform-spawned thread named `anthropic.advisor`. Every case gives the action and the expected behavior.

**Case 1: targeted interrupt.** During a consultation, send `user.interrupt` with the advisor thread's `session_thread_id`. *Expected:* the consultation is abandoned, the agent receives a generic notice and continues, and the turn does not fail. A consultation that fails on its own ends the same way, so the app must not report a failed turn for either.

**Case 2: session-level interrupt.** During a consultation, send `user.interrupt` without `session_thread_id`. *Expected:* the whole session halts, primary thread included, and the advisor thread terminates with no advice delivered.

**Case 3: client-sent redacted block.** Send an event whose content includes `{"type": "redacted"}`. *Expected:* a 400, since clients cannot submit such blocks.

**Case 4: search for advisor thinking.** Inspect every event of a consultation. *Expected:* no advisor thinking anywhere, because it is never surfaced.

**Case 5: removal on a legacy agent.** Run the app's "remove advisor" action on an agent whose `multiagent` type is the older `coordinator`. *Expected:* the app resends the block with the same type and an `agents` list lacking the advisor entry, or sends `"multiagent": null` when that entry was the only one. *Fail the test* if it sends a `multiagent_20261001` block with the advisor disabled: a type change replaces the whole block, discarding `agents` and leaving `subagents` and `workflows` at their defaults, which are on.